Halfway through an account-review exercise, a sales director named Olivia saw the agent report that a customer's executive sponsor had just left. She opened a browser to look up the company and found nothing, then asked the facilitator whether the tool was broken.

Nothing was wrong. She was working in anthropics/agent-sdk-workshop, the hands-on workshop repo for the Python Claude Agent SDK, where all companies, people and services in the mock data are fictional. Her exercise was the account-intelligence breakout, and account A-2201 is a deliberately tricky case: usage metrics look healthy while the sponsor has gone.

Mock data here means the static JSON in the repo that backs every tool. It serves as scaffolding for teaching the pattern, and in production the mock implementations would be swapped for real integrations with the same `@tool` contract. A maintainer writing data for a new breakout uses invented names too.